Ingrid is the Primary Owner of her company's Claude Enterprise organization. The data team has asked her for credentials so that their reporting tool can fetch Claude usage numbers automatically, and she wonders whether she can hand the chore to someone else.

She can't. The request is for the Analytics API, which offers programmatic access to the analytics dashboard's usage and engagement metrics, and only the Primary Owner can enable it and create Analytics API keys. The steps are:

1. Open Organization settings > API.
2. Under APIs, turn on Analytics API.
3. Under Keys, click "+Create key" and select the `read:analytics` scope.

With the key created, the data team can use it to pull the metrics into their tool.